**Refused summary while a background tool is still working**

Q: Worst combination: message thread, `compaction` block with `content: null`, `stop_reason` of `"refusal"`, and an async tool call still reporting `status: "running"`. I normally fall back to a handwritten summary. Fine here?

A: Skip that fallback while the call runs. A thread begun from your own summary doesn't contain the call, so its later results would have no call to answer.

Two approaches preserve the call under threshold compaction (beta) on the Claude API: resending the same request, or sending the full conversation without `thread`. Since your `stop_reason` is `"refusal"`, take the second one and send everything without `thread`. Had it been `"compaction"`, either approach would keep the call.